**Q: `bedrock-runtime` user here. Which Claude models can switch effort mid-chat?**

Six can, in beta. Amazon Bedrock (`bedrock-runtime`) supports per-message effort on Claude Fable 5.2, Claude Mythos 5.2, Claude Fable 5.1, Claude Opus 5.6, Claude Opus 5.5 and Claude Sonnet 5.6. With per-message effort, you place a `role: "system"` message in `messages`, give it empty `content` and the new level in `output_config.effort`, and leave the top-level effort value alone. This is the list that applies to the Amazon Bedrock InvokeModel API. There, `mid-conversation-output-config-2026-07-01` goes in the `anthropic_beta` array of the request body. On Amazon Bedrock, models that lack the feature reject the message with a 400 error saying `Extra inputs are not permitted`.